Trying a customer-managed encryption key (CMEK) on Claude Enterprise calls for a separate organization, because adding a key can't be undone and some features turn off or change for all users. When an Owner or Primary Owner is ready to add a Google Cloud KMS key, the dialog box asks for a **Display name**, the **Google Cloud KMS** selection, and confirmation of having read the CMEK documentation. It opens from **Add key** under **Encryption keys**, on the Data and privacy page of **Organization settings** in claude.ai (claude.ai/admin-settings/data-privacy-controls).